A new hire who is given a departed colleague's email address could end up signed in to the colleague's old account at a connected service. To prevent that, the admin removes the departed person from every connected service before the address goes back into use. Taking them out of the Claude organization isn't enough alone: it ends new sign-ins by Claude, but whatever access a service already granted continues until expiry. This warning applies to Claude-issued auth, the beta identity source that matches users by email under Enterprise-managed auth on Team and Enterprise plans.